For questions about a Clear Street account, Claude has the tools `get_account`, `get_account_pnl_summary`, `fetch_account_activity` and `fetch_account_real_time_activity`. For questions about an entity, the counterparts are `get_entity`, `get_entity_pnl_summary`, `fetch_entity_activity` and `fetch_entity_real_time_activity`. Each full name begins with the same prefix, as in this example:

```
studio-public-api.get_entity_pnl_summary
```

All eight, along with the `studio-public-api.` prefix, belong to the Clear Street Studio connector listed in the Claude marketplace.